**Checking how many tokens a generated document took**

To see how many tokens went into and came out of a request that builds a document with Claude Skills, a Python developer can inspect the object that `client.beta.messages.create` returns. In "Claude Skills for financial applications", a Claude Cookbook notebook from October 15, 2025, the helper function `create_skills_message` prints both counts when its `show_token_usage` argument is true, which is the default. The numbers come from `response.usage.input_tokens` and `response.usage.output_tokens`:

```python
tokens_in = response.usage.input_tokens
tokens_out = response.usage.output_tokens
```